**Two checks before automating the critique**

Priya maintains onboarding guides for a logistics firm. She has noticed that her guides drafted with Claude get better after she comments on them, and she wonders whether a second model call could take over the commenting.

The evaluator-optimizer workflow from the Claude Cookbook (December 2024) is built for this: one LLM call generates, another evaluates and gives feedback, and the cycle repeats. Two signs show that a task is a good fit.

1. The LLM's responses can be demonstrably improved when feedback is provided.
2. The LLM can provide meaningful feedback itself.

Priya's experience already covers the first sign, since her comments visibly improve the drafts. The second sign is still open. She can check it by asking the model to critique a few drafts and comparing its remarks with her own. If the remarks are meaningful, both signs are present and the workflow fits.